**Q: How does my server prove its identity to `auth.claude.com`? I was told only certain identity vendors are supported.**

You aren't restricted to a vendor list: any OpenID Connect issuer works. In Claude Platform OAuth (beta), your back end can authenticate its calls to `auth.claude.com` by presenting a token that your own identity provider issued. The mechanism behind this is Workload Identity Federation.

Anthropic does offer guides for common identity providers, which may be where the idea of a fixed list came from, but the stated criterion is being an OpenID Connect issuer. If you plan to offer Linked billing, where customers pay for Claude usage through their own organization, an identity provider that issues tokens to your back end is one of the prerequisites.